De novo miniproteins are typically very stable, according to the binder-gauntlet thresholds reference in anthropics/life-sciences: they have a melting temperature (Tm) above 70 °C, many above 90 °C, resist trypsin and last weeks at room temperature. Among the studies cited are Rocklin et al. (Science 2017), which tested more than 15,000 designs for protease stability by display, and Tsuboyama et al. (Nature 2023), with 776,298 stability measurements on domains of 40–72 amino acids.